Up to three rounds are allowed when a condensed report part still exceeds its word ceiling. Rejection is a separate outcome, in which the part stays at the length it had. It applies to output that fails to get shorter, removes too much, loses more than half of the figures or opens with something other than a heading. These rules are stated in `condense_part.md`, the condensing prompt of the Clinical Trial Forecast skill in Anthropic's anthropics/life-sciences repository.